**Q: Pay benchmarks, headcount plans, attrition trends: which skills in Anthropic's HR Plugin map to these?**

Each has its own skill, meaning domain knowledge that Claude draws on automatically when relevant.

For pay, `compensation-benchmarking` benchmarks compensation against market data, looking at base, equity and total comp. For headcount, `org-planning` covers headcount planning, org design and team structure optimization. For attrition, `people-analytics` analyzes workforce data, including attrition trends, engagement signals and diversity metrics.

These are three of the six skills in Anthropic's HR Plugin, found in the `human-resources` folder of the knowledge-work-plugins repository. All of them work without any integrations connected.